Owen does front-end QA for a travel site. He wants one Claude Code helper that can drive a real browser, although his normal session has no browser tooling, and he also wants it to use the GitHub server he already has configured.

A custom subagent with the `mcpServers` frontmatter field fits. MCP servers supply extra tools, and this field gives a subagent access to servers that aren't available in the main conversation. It is a list, and every entry takes one of two forms: an inline server definition written out in the file, or a string naming a server already configured in the session.

```yaml
mcpServers:
  - playwright:
      type: stdio
      command: npx
      args: ["-y", "@playwright/mcp@latest"]
  - github
```

Here `playwright` is inline and `github` is a reference. If the file lives in the project's `.claude/agents/` directory, the inline server loads only after Owen trusts that folder.